**Should a tool hand back the entire database record?**

Usually a lookup tool has access to far more columns than Claude's next step requires. Passing all of them to a model like `claude-sonnet-5-6` through the Claude API wastes context and buries the relevant values. Trim the output to the fields needed for that next step. Where the record has both an opaque internal reference and a slug or UUID, return the latter, because it is semantic and stable. Output shaped this way is described as high-signal.